**Q: Time is tight this week. If a sentence from the Claude for Law School Clinics plugin has no VERIFY or UNCERTAIN tag on it, I can treat it as checked and move on, can't I?**

You can't. The README for Claude for Law School Clinics, in Anthropic's claude-for-legal repository, says: "Trust the flags more than the absence of flags." Flags are the inline markers, such as `[VERIFY: claim — check source]`, that point to something needing a check. A statement without one means only that the skill is confident. It does not mean that the student or the attorney may skip verification. According to the README, ABA Formal Opinion 512 requires verification regardless, so unflagged statements get checked too.